**Is there a way to ask Claude about how people in different jobs are using AI, with answers based on real data?**

Yes. Anthropic has released a connector for the Anthropic Economic Index, and you can find it in claude.ai. The Anthropic Economic Index measures how AI is actually being used in the economy, and the connector lets anyone explore it from inside a Claude chat. You can ask about AI use across three dimensions: occupations, tasks, and places. A question about which jobs lean on AI most, for instance, falls squarely within what the connector covers, and you pose it to Claude in ordinary words.